**I believe the integration-management status report treats a refused consent differently from one that's merely gone unanswered. Is that so?**

It is. In the `--report` output of the integration-management skill, from the corporate-legal plugin in Anthropic's claude-for-legal repository, the Required Consents block shows the deadline and the days remaining, then counts consents in five states: obtained, in negotiation, outreach sent, not started and refused.

Two kinds of flags sit below the counts. An "AT RISK" line names a counterparty whose deadline is a stated number of days away and who has not responded to outreach. A "REFUSED" line names a counterparty who said no, notes that the purchase agreement obligation is not met, and says to escalate to outside counsel.